`idp_group_name` and `seat_tier` are the two fields of each `current_mappings` entry in the `org_sso_seat_tier_mappings_updated` activity of the Claude Compliance API (`GET /v1/compliance/activities`). The string `idp_group_name` is the name of the identity provider group. The optional `seat_tier` is the seat tier assigned to members of that group, and it is null if the mapping assigns no seat. An entry for a group named "Contractors" whose mapping assigns no seat looks like this:

```json
{
  "idp_group_name": "Contractors",
  "seat_tier": null
}
```